Which file counts as authoritative in the knowledge-wiki quickstart of Anthropic's `claude-quickstarts` repository? The agent guidance in `managed-agents/knowledge-wiki/CLAUDE.md` names one file as the source of truth and says that edits are made to that file directly. It is the quickstart's runnable notebook, `distill_documents_into_knowledge_wiki.ipynb`.